**Reading large files in full with Claude Code**

File reads in Claude Code are capped by a token limit whose default is 25,000 tokens or more. Larger files can be read in two ways. Claude can make a read with the `allow_large` parameter, which may exceed the cap provided the context window has space for it. You can also replace the default limit yourself through the environment variable `CLAUDE_CODE_FILE_READ_MAX_OUTPUT_TOKENS`, shown here with a sample value:

```json
{
  "env": {
    "CLAUDE_CODE_FILE_READ_MAX_OUTPUT_TOKENS": "60000"
  }
}
```